Whether a person has already joined decides how they get into a Claude Enterprise group. For someone still outside all of the enterprise's organizations, list the groups in `rbac_group_ids` when creating their invite, and they are assigned on acceptance. A direct add for that person returns 404. For an existing member of any of those organizations, send their `user_id` with a `write:rbac_groups` key to the Admin API's `POST /v1/organizations/rbac_groups/{rbac_group_id}/members`. The invite route looks like this in the Python SDK and needs both `write:members` and `write:rbac_groups`:

```python
client = anthropic.Anthropic()

invite = client.organization.invites.create(
    email="newhire@example.com",
    role="managed",
    rbac_group_ids=["rbac_group_01UvWxYzAbCdEfGhIjKlMn"],
)
```